**Dating the models in a legacy service**

While writing an upgrade history for an old ticket-tagging service, Ingrid found the string `claude-3-5-sonnet-20240620` in one commit and vague mentions of "haiku" in two others. She wanted to match each commit to a release of the Anthropic TypeScript SDK.

Three 2024 releases line up with her notes. Version 0.18.0 (2024-03-13) added a haiku model. Version 0.24.0 (2024-06-20) added the `claude-3-5-sonnet-20240620` model. Version 0.32.0 (2024-11-04) added a new haiku model.

The two haiku entries are separate additions, almost eight months apart, so the SDK version pinned in each commit helps Ingrid place them. A commit on 0.18.0 through 0.31.0 came after the first haiku addition and before the second. The Sonnet commit fits version 0.24.0 or later.